Hiro's account tests need a live database and send real messages to inboxes, which makes them awkward to run. He is looking for a way to exercise the logic alone.

The sample authentication tests in Anthropic's guide "Scaling agentic coding across your organization" isolate the code under test with four techniques. A `@pytest.fixture` builds the system with a `Mock()` standing in for the database connection. `patch.object(..., return_value=...)` stubs database and internal methods. `pytest.raises(...)` checks for errors, and `assert_called_once()` confirms that the reset email was sent.

```python
@pytest.fixture
def auth_system(self):
    return AuthSystem(secret_key="test_secret", db_connection=Mock())
```

```python
with patch.object(auth_system.db, 'get_user_by_email', return_value=mock_user):
    with patch.object(auth_system, '_send_reset_email') as mock_send:
        result = auth_system.request_password_reset("user@example.com")
        assert result['success'] == True
        mock_send.assert_called_once()
```

Here `mock_user` is a `Mock()` given an `id` and an `email`. With the lookup and the sending method both replaced, the test touches neither a database nor a mail server.